A language-tutoring app runs on a standalone Claude Console organization. Its developer switches on the **Compliance API** toggle today, then tries reading organization events with an admin credential made last year, before the toggle was on. The old key does not reach them.

Timing explains it. A Console Admin API key (`sk-ant-admin01-...`) receives its Compliance API scopes at creation and never gains more afterward.

| To reach | Create the key |
| --- | --- |
| The Activity Feed, with `read:compliance_activities` | While the Compliance API is on for the organization |
| Safety Cases and Safety Notices | While the Safety Cases API is available to the organization |

The fix is for an organization admin to create a fresh key on the Admin keys page in the Claude Console, now that the Compliance API is enabled. Enabling a feature later never upgrades an existing key.